The `workflows` member of a `multiagent_20261001` block has no dependency on the other two members in Claude Managed Agents (beta). Dynamic workflows, programs that run many agents in phases, operate when the agent has a roster (`subagents.predefined_agents`), an advisor model, both or neither. The roster is optional because a workflow can define the agents it needs. That ability comes from `workflows.inline_agents`, whose default is `{"type": "enabled"}`; it disappears if the setting is disabled. Amazon Bedrock supports only the `coordinator` type, which starts no workflow runs.